**Q: Doesn't a regulated team need its own separate organization in Claude Enterprise?**

Not necessarily. In Claude Academy's Claude Enterprise example, the company Pluto has a regulated function, Payments & Trust, and still runs one organization. Its structure has these parts:

- Groups aligned with the org chart
- A cross-unit Engineering group
- A dedicated payments-eng group

The single organization keeps all five business units in one rollout and one usage pool. The payments-eng group does the isolating, keeping the regulated function's settings apart without a second organization. How many organizations you run is one of the hard-to-undo settings in a rollout, so consider whether a dedicated group meets the need, as it did for Pluto, before you commit to a split.